Deleting a moved thread in a Claude Code project removes the thread but not what Claude already read from it. A moved thread is one that **Move to project** started from a copy of a claude.ai chat or cloud session. After you delete it, the project conversation, where Claude coordinates the work, and the project's other threads keep whatever Claude had already read from that thread. Projects are in public beta.